**Merging a progress update when the message is already on a thread**

Some async tool situations on the Claude API call for rewriting a result that was already sent, for example folding a progress update and a newer result into one block after an empty response. With an ordinary `messages` array that the application holds, this is a direct edit. It doesn't work where later requests can't alter earlier messages, which is the case on a message thread. There, the developer edits a local copy of the conversation and replays it in a new thread.